**Q: My meeting is set to record to Zoom's cloud. Am I right that a webhook tells me when it's done, and I then fetch the files with a separate REST call?**

Yes, that is the cloud recording path in the Zoom plugin's Meeting SDK Bot (Linux) guide, and two skills in the plugin divide it. The `zoom-webhooks` skill covers receiving the `recording.completed` event, which you subscribe to. The `zoom-rest-api` skill covers downloading the assets through the recordings APIs, using either of two endpoints:

- `GET /meetings/{meetingId}/recordings`
- `GET /users/{userId}/recordings`

The first is addressed by meeting ID and the second by user ID. On this path the Meeting SDK serves only to make the bot join the meeting.